A genealogy hobbyist's research app lets Claude, running as `claude-opus-5`, juggle census and parish-record sites in separate tabs. After each tab change, the developer's code replies with a screenshot and the word "OK". After a failed close, it sends an error along with the tab list.

Both habits break the rules of the Claude API's browser use tool (`browser_toolset_20260801`). For `new_tab`, `switch_tab`, `close_tab`, and `list_tabs`, success means that `content` holds one `browser_state` block, the structured tab inventory, and nothing else: no text, no image. The API writes the sentence Claude reads. Failure is the mirror image: ordinary error text, `is_error: true`, and no `browser_state`.

```json
{
  "type": "tool_result",
  "tool_use_id": "toolu_01WvHSbQVV9j5nWGvTmk4vNL",
  "toolset_name": "browser",
  "is_error": true,
  "content": [{ "type": "text", "text": "No open tab has tab_id tab-7." }]
}
```